**Which events end up in the Access Transparency transparency log?**

Two event types: `anthropic_access` and `cmek_preserve`. These are the Access Transparency events, and the transparency log (beta, available through the Claude Compliance API) is an append-only, cryptographically signed record of them.

Timing matters too. Each event of these types that is recorded for your organization after the log was created gets appended. Anthropic maintains the log when Access Transparency is enabled, and it is created with the first such event recorded after enablement. Since the log is append-only, new entries are added at the end of the existing history.